A biology graduate student named Leo wants help cleaning up his lab's analysis scripts, which are stored on GitHub. He has heard that Claude can do this remotely, and he is bracing himself to rent a server, copy the code over and install compilers and package managers by hand.

That preparation is handled when he starts a Claude Code cloud session, a session that runs on cloud infrastructure instead of his own computer. Claude Code creates an isolated virtual machine for the work and clones his GitHub repository into it. The environment comes pre-configured with common development tools and language ecosystems, so it doesn't begin as an empty box. Leo's part is to select the lab's repository and describe the cleanup he wants done.